Anyone building agents on Amazon Bedrock should know that some parts of defining an agent work differently on that platform. Bedrock is one of four places where Claude Managed Agents is offered, and the others are Claude Models on Google Cloud (Anthropic managed), Claude Platform on AWS and the Claude API. Availability is beta in all four. The header value that identifies this beta is `managed-agents-2026-04-01`.